The `/create-docker-mcp-tunnel` command in Anthropic's mcp-tunnels plugin includes a troubleshooting matrix along with its setup steps. The matrix covers TLS handshake failures, the gotcha that `routes` must be a map, the `tls.key` permission issue, the trap that config is not hot-reloaded, and upstream IP validation. The command also carries the operational basics for token rotation and certificate renewal.